Someone who wants to study Claude Tag and then test what they learned should set aside 15 minutes for one quiz at the end of the lessons. A completion badge is the step that follows that quiz. Both belong to the Claude Academy course named "Introduction to Claude Tag", which labels its assessment "Quiz 1 of 1", so there is no second quiz to plan for.